A brewery's production-scheduling assistant was specced around Claude Opus 5.6 on Microsoft Foundry. Then the developer noticed that the deployment is the one hosted on Azure. Schedules get revised over a dozen turns, so Claude should reuse what it reasoned earlier.

That depends on preserved thinking, which determines whether a model can use thinking blocks sent back from previous turns. The two Foundry hostings differ in the Messages API:

* **Hosted on Azure:** four models, namely Claude Opus 5.5, Claude Sonnet 5.6, Claude Sonnet 5.5, and Claude Haiku 5.5.
* **Hosted on Anthropic:** nine models, which are those four plus Claude Fable 5.2, Claude Mythos 5.2, Claude Fable 5.1, Claude Mythos 5.1, and Claude Opus 5.6.

The developer can stay on Azure hosting with one of its four models, such as Claude Opus 5.5, or use Anthropic hosting, where Claude Opus 5.6 has the feature.